**Adjusting one browser action at a time**

Kwame develops an internal assistant for a freight forwarder. It works in a browser, and he wants to know whether settings exist for individual actions, such as closing a tab or uploading a file, and which type names to look for.

The Claude Messages API defines config override objects for browser tools on a per-tool basis. Three of them pair up like this:

```
BrowserCloseTabConfig      close_tab
BrowserDoubleClickConfig   double_click
BrowserFileUploadConfig    file_upload
```

`BrowserCloseTabConfig` holds the config overrides for `close_tab`, `BrowserDoubleClickConfig` holds those for `double_click`, and `BrowserFileUploadConfig` holds those for `file_upload`. These objects are separate from each tool's input type. `BrowserFileUploadInput`, for example, describes a single upload's target and files, while `BrowserFileUploadConfig` carries the tool's config overrides. For the upload tool's overrides, Kwame looks for `BrowserFileUploadConfig`.